The Enterprise Admin Console is meant for organizations that run Claude Desktop on third-party clouds, and it comes with a precondition. An organization can use it only once Anthropic has set up an organization for that deployment. Anthropic stated this condition when it announced the optional web console in beta on September 8, 2026.